Unexpected headers show up on the Claude requests of a Go ticket-resale monitor right after its SDK upgrade. Nobody changed the code, but an old line in the container's environment lists those very headers. It had seemed to do nothing, since the service also has its API key in the environment.

The variable is `ANTHROPIC_CUSTOM_HEADERS`. In the Go SDK v1, it and `ANTHROPIC_WEBHOOK_SIGNING_KEY` were read only when neither the environment nor a profile on disk held a credential. With `ANTHROPIC_API_KEY` set, both were skipped.

In the Go SDK v2, which uses API version `2026-10-21`, both variables apply to every client that `anthropic.NewClient` builds. Before upgrading, check each environment for them and remove stale values. A team that wants them to apply can now set them next to an environment credential.